User-defined tools on the Claude API are tools for which the developer writes the schema, runs the code and returns the results. They are client-executed, so the operation happens in the developer's application. They are also the most common case, accounting for the vast majority of tool-use traffic. Their purpose is to call application-specific logic, such as a database query, an HTTP call or a file write.